**Four mistaken beliefs about data residency on the Claude API**

Data residency lets a developer control where Claude inference runs, using the `inference_geo` setting (`"us"` or `"global"`), and where data is stored. These corrections concern the first-party Claude API.

**"Every Claude model accepts `inference_geo`."** Support is limited to select models. Older models don't support the parameter, and a request to one of them that includes it returns a 400 error.

**"Managed Agents supports fewer models than the Messages API."** On the Claude API, both offer data residency on the same eighteen models: Claude Haiku 5.5; Claude Sonnet 4.6, 5, 5.5 and 5.6; Claude Opus 4.6, 4.7, 4.8, 5, 5.5 and 5.6; Claude Fable 5, 5.1 and 5.2; Claude Mythos 5, 5.1 and 5.2; and Claude Mythos Preview. What differs is where the value goes. A Messages API caller sets it per request or as a workspace default, while Claude Managed Agents pins it in the agent's model configuration.

**"Zero data retention eligibility is unconditional."** The feature is eligible for zero data retention, but restrictions apply to Covered Models. It is also eligible for HIPAA readiness, and the Covered Models qualifier is attached to the zero data retention status.

**"The eligibility statuses describe every endpoint that has a geo setting."** They are stated for one applicable endpoint, `/v1/messages` when called with `inference_geo`. A Messages API request to Claude Sonnet 5.6 whose body includes the following field is such a call:

```json
"inference_geo": "us"
```